Canceling a self-hosted worker in Claude Managed Agents (beta) while it is running a session makes the worker shut that session down first and exit afterward. A self-hosted worker is the process on your own infrastructure that claims sessions from an environment's work queue and runs their tool calls. The shutdown on cancellation follows the same path as the response to a session stop request. Killing the process is different: a killed worker performs no teardown whatsoever.